**Why the oncall-kit web shop example avoids CI**

To demonstrate that it works out which failure classes a particular team actually has, instead of presuming CI's, anthropics/oncall-kit walks through a full setup on a payments and checkout rotation. The shop in that walkthrough is made up, and its on-call channel is `#checkout-oncall`. Readers who want to see the whole fictional run, along with the files each phase generated, will find it in the repository under `examples/run1-webshop`.